If Claude Code stops a local MCP server in an organization managed in Anthropic's Enterprise Admin Console, a change from version 2.1.335 may be the reason. From that release on, local servers are stopped unless an admin's allowlist names them, whenever the option "Allow local MCP servers" has been turned off.